**The `code_execution_tool_result` block in the final response**

`code_execution_tool_result` is the block that reports a completed code run in programmatic tool calling on the Claude API, where code calls your tools via `code_execution_20260120` or later. Its `tool_use_id` is the ID of the code execution `server_tool_use` block. Claude's `text` answer follows it, and the final response has `stop_reason: "end_turn"`. With the output shortened:

```json
{
  "content": [
    {
      "type": "code_execution_tool_result",
      "tool_use_id": "srvtoolu_abc123",
      "content": {
        "type": "code_execution_result",
        "stdout": "Top 5 customers: ...",
        "stderr": "",
        "return_code": 0,
        "content": []
      }
    },
    { "type": "text", "text": "I've analyzed the purchase history from last quarter." }
  ],
  "stop_reason": "end_turn"
}
```